Whether a finance team should automate its post-close commentary in Claude depends on how it treats the budget-vs-actuals export. If the export counts as sensitive, a person should type `/variance-commentary` (the team's saved skill) after close, because Claude's safety guidance advises against unattended runs that touch sensitive files. If it doesn't, Claude can prepare the commentary or a flash report on a recurring basis as a scheduled task. Even then, each draft needs checking against its export before anyone shares it.